Sofia, a research engineer, connected an issue tracker tool to Claude Desktop as an MCP server. She put its access token in the server's arguments in `claude_desktop_config.json`. Next week she starts working on a university cluster that other people administer.

She'll use Desktop's SSH sessions, which run Claude Code on a remote machine. For these sessions, Desktop sends two kinds of values from `claude_desktop_config.json` to the remote machine unchanged: each MCP server's arguments, and its environment variables that start with `MCP_`. Her token sits in the arguments, so the cluster would receive it as written. Moving it into a variable whose name starts with `MCP_` wouldn't help, since Desktop sends those too.

Secrets should stay out of both places unless the user trusts the remote machine with them. Sofia doesn't trust the cluster with this token, so she removes it before connecting.